**Key permissions become agent permissions**

A vault key in Claude Managed Agents (beta), meaning an API key saved in the platform's credential store, carries all of its permissions over to the agent. Whatever the key allows, the agent can do. If the key is broader than the task requires, the blast radius grows should the agent behave unexpectedly. The recommended practice is to scope the key minimally, granting only what the task needs.